**Posting Claude's final message from a remote runner**

For a test driver to match a reply to the session it dispatched, the reply must arrive under the `session_...` ID that the Claude Code CLI printed. The runner exports the same ID in `cse_...` form as `CLAUDE_CODE_REMOTE_SESSION_ID`, so the remote capture Stop hook rewrites the prefix into `$sid` before sending:

```sh
jq -r '.last_assistant_message // empty' | \
  curl -fsS -X POST --data-binary @- "$E2E_REPLY_URL/$sid" >/dev/null 2>&1
```

Every path ends in exit code 0, and an empty ID or destination makes it a no-op. The destination variable, set on the runner, is `E2E_REPLY_URL`. Self-hosted environments are a public beta on Team and Enterprise plans.